**Q: I'm setting `user.id` baggage before calling Claude through the Anthropic SDK, yet the API spans come back without it. What should I check?**

Baggage is the set of key-value pairs in the W3C `baggage` header, and several things can keep the entry off your Claude API spans:

1. Register the W3C baggage propagator with OpenTelemetry, because the SDK writes headers through your application's propagator. C# doesn't need this step.
2. In TypeScript, register a context manager as well.
3. Inspect the value itself. The API drops a `user.id` that contains an email address.
4. Find out whether your organization has a HIPAA or FERPA data-handling restriction with Anthropic. In that case the API doesn't set `user.id`.